**Our company has more than one account with the same MCP provider. How do I tell a Claude Managed Agents `wag` credential which account it's for?**

Use `aud_tenant`. It's an optional field on the `wag` credential used for workload authorization grants, a Claude API beta (available by request) that lets an agent call an OAuth-protected MCP server under its own identity. The value is the identifier of your account on the authorization server, for example `acme-prod`:

```json
{
  "type": "wag",
  "mcp_server_url": "https://mcp.example.com/mcp",
  "aud_tenant": "acme-prod"
}
```

Set it if the server requires one. Having several accounts on one server, as you do, is the typical reason, and the MCP server's documentation will confirm it. In the SDKs the field is `audTenant` for Java and PHP and `AudTenant` for C# and Go.